The infrastructure job at a fitness tracking app can list the places where Claude API traces are sent, and it can test them, but it can no longer add a new collector. The job authenticates with an Admin API key from the Claude Console.

A change on December 9, 2026 explains this. From that date, API keys from the Claude Console, including Admin API keys, could only view and test telemetry destinations. Adding, changing, disabling, or deleting a destination began to require one of three routes:

- the Claude Console,
- signing in to the `ant` CLI as an admin,
- a service account's `org:admin` token.

For an unattended job, the service account's `org:admin` token is the natural choice. With either a sign-in or a token, `ANTHROPIC_API_KEY` must be left unset, so the developer also removes that variable from the job's environment.